**Lesser-known programming languages and Claude Fable 5.1 safeguards**

Lesser-known programming languages make false positives from Claude Fable 5.1's safety classifiers more likely. A false positive is a benign request that gets blocked and returns `stop_reason: "refusal"`. The mitigation is context: explain to the model what the language is and how it works. One way to supply that is to give Claude Fable 5.1 access to the documentation for the language.